**Finding out why a Claude Managed Agents session stopped**

The reason a session paused, for instance `end_turn`, `requires_action` or `budget_reached`, is given as the `stop_reason` on `session.status_idle`. Failures surface in `session.error`, which pairs a typed `error` with a `retry_status`. Other state changes are announced by `session.status_running`, `session.status_rescheduled` and `session.status_terminated`, and by `session.updated` and `session.deleted`. Consumption is reported in `session.usage`, and multiagent sessions add `session.thread_*`. Claude Managed Agents, Anthropic's hosted agent harness, calls this family session events.